Update a Memory is a beta endpoint of the Managed Agents memory store API in the Claude API on Amazon Bedrock. It modifies one existing memory, which is a text document stored at a path inside a memory store. The request is a POST to the regional Bedrock host:

```
POST https://bedrock.$AWS_REGION.amazonaws.com/anthropic/v1/memory_stores/{memory_store_id}/memories/{memory_id}
```

A single call can replace the memory's text through the `content` body parameter, rename the memory through the `path` body parameter, or do both together.